A marine biologist based in Auckland runs reef surveys with field assistants in Fiji, Tonga, Palau and the Solomon Islands. The assistants email her rough logs so that she can summarize them with an AI assistant, because she assumed that small island nations would not be served.

They can use Claude themselves, since all four countries are locations where it is accessible. In Oceania, Claude can be accessed in Australia, Fiji, Kiribati, the Mariana Islands, the Marshall Islands, Micronesia, Nauru, New Zealand, Palau, Papua New Guinea, Samoa, the Solomon Islands, Tonga, Tuvalu and Vanuatu. When she opens a new survey site, she can match it against these names or against the full list in the Claude Help Center article "Where can I access Claude?".